A print shop's client phones to cancel a brochure while Claude is still revising the copy. The developer of the shop's job board wants to halt that work and hand the same agent the next order without starting over.

In Claude Managed Agents (beta), the brochure is an outcome, a goal defined by `user.define_outcome` that the agent revises until a grader accepts it. Sending a `user.interrupt` event through `client.beta.sessions.events.send` (Python SDK) pauses it. The outcome is marked `result: "interrupted"` and the session goes `idle`, ready for a new outcome or an ordinary conversational turn.

There is one state where this fails quietly. If the session is paused at its budget (`budget_reached`), the interrupt is accepted and ignored, and the brochure outcome remains active. The job board should therefore wait to see the `interrupted` result before marking the order as halted.